How can you tell how the server judged a tool call in a Claude Managed Agents session? Read the event for that call, `agent.tool_use` for an agent tool or `agent.mcp_tool_use` for an MCP tool. On September 10, 2026, both event types gained `evaluation` next to `evaluated_permission`. The field accompanied a new permission policy in which the server chooses among executing a call, rejecting it, and waiting for the developer to approve it. That policy is named `auto`.